Partway through the month, a language-tutoring app begins receiving 400 responses from the Claude API. Nobody has deployed anything, and the same requests worked yesterday. The developer spends an hour hunting for a malformed field.

The likelier suspect is a spend limit, a ceiling on usage costs that the team set itself. When usage reaches an organization or workspace spend limit that you set, the Claude API returns a 400, the status that also signals `invalid_request_error` problems with a request's format or content. The developer should compare usage against the limits set on the organization and on the workspace.

One exception affects where to look. Spend limits on the Claude Code workspace can return a 429 instead of a 400. Alerting code that watches for exhausted spend limits therefore needs to consider both statuses if the team uses that workspace.